A recipe-aggregation site gives Claude a browser and a separate file tool. For convenience, the developer mounts the same project folder into both and lets all sessions share one container. She asks what a safer layout looks like.

For the browser toolset, in beta in the Claude Python and TypeScript SDKs, each session gets its own dedicated, minimal-privilege container or VM. Inside it:

- The browser runs as a non-root user.
- The root filesystem is read-only where the browser allows that.
- Nothing is mounted from the host except the upload and download directories she configured, if she has any.
- No filesystem is shared with other tools Claude can call.

Her setup breaks this in two places. The shared container becomes one per session, and the project folder mount goes away, since it links the browser to the file tool.